**Q: Does the Asana connector for Claude only deal with tasks and projects? I figured it had nothing for people in a workspace, and no search beyond tasks.**

That belief is mistaken on both counts. The Asana connector's listing in the Claude marketplace includes two user tools and a search tool whose name is not tied to tasks:

```
get_user
get_workspace_users
search_objects
```

The user tools are `get_user`, which is singular, and `get_workspace_users`, which refers by name to the users of a workspace. The search tool is `search_objects`. It is listed separately from `search_tasks_preview`, the other tool on the Asana connector's list whose name begins with `search`.